**Editor's markup: correcting an onboarding handout on Claude Managed Agents**

Tomás drafted a handout for engineers joining his team, which uses Claude Managed Agents. The handout defines an agent correctly, as a reusable, versioned configuration of model, system prompt, tools, MCP servers and skills, referenced by ID whenever a session starts. Four other sentences needed changes.

> Draft: "Agent configurations exist only on the Claude API."

Too narrow. Three more platforms support them: Amazon Bedrock, Claude Platform on AWS, and Claude Models on Google Cloud (Anthropic managed). Add a caution that some of the agent setup behavior works differently on Amazon Bedrock.

> Draft: "The beta header is `managed-agents`, and it matters only for the newest models."

Two errors. The required value includes its date: `managed-agents-2026-04-01`. And agent configurations are in beta on every model, older ones such as `claude-opus-4-6` as much as `claude-sonnet-5-6`.

> Draft: "Transcripts clear themselves once a session's work is done."

Incorrect. Write instead: "Each session is a stateful resource, and its transcript persists until we delete it."

> Draft: "Managed Agents is never eligible for zero data retention."

Nearly right, but "never" drops the one exception. Managed Agents is not eligible for zero data retention (ZDR) except for self-hosted Managed Agents under Legacy ZDR. Tomás first proposed "self-hosted means eligible" as a fix, which overshoots in the other direction, because the exception names Legacy ZDR as well as self-hosting. The final wording was: "Not eligible for ZDR; the only exception is self-hosted Managed Agents under Legacy ZDR."